**Working with externally stored sessions from TypeScript**

Running, inspecting, and managing sessions kept in external storage is possible with eleven functions of the TypeScript Claude Agent SDK. They are `query()` and `startup()`; the read functions `listSessions()`, `getSessionInfo()`, and `getSessionMessages()`; the management functions `renameSession()`, `tagSession()`, `deleteSession()`, and `forkSession()`; and the subagent functions `listSubagents()` and `getSubagentMessages()`. Each one switches from the local filesystem to your backend when you hand it a `SessionStore` adapter through the `sessionStore` option.